**Three mistaken beliefs about verifying a backup**

*"Verification needs a maintenance window."* A database backup of self-hosted Claude Managed Agents is checked while the deployment runs. The backup goes into a second database, `<database>_restored`, which is dropped afterward. On Docker Compose, one command run in the live stack's Compose directory creates that database and loads it:

```bash
docker compose exec -T postgres sh -c 'psql -U "$POSTGRES_USER" -d postgres \
    -c "DROP DATABASE IF EXISTS ${POSTGRES_DB}_restored" -c "CREATE DATABASE ${POSTGRES_DB}_restored"' \
  && age -d -i cma-backup.agekey cma_server-<old-version>.dump.age \
  | docker compose exec -T postgres sh -c 'pg_restore -U "$POSTGRES_USER" -d "${POSTGRES_DB}_restored" --no-owner --exit-on-error'
```

Replace only the backup key and backup paths. Output of `DROP DATABASE` and `CREATE DATABASE`, followed by no error, signals success.

*"A proper test boots a server on the copy."* The pass criterion is an error-free load. A server on the second database would repeat the turns that were unfinished in the backup and would call your inference provider and MCP servers. If you use the Files API, your stored files could be deleted too.

*"On Kubernetes, any `pg_restore` and the unedited connection string will do."* The tool's major version has to equal that of the database server. Once a database administrator has created `<database>_restored`, the connection string must name that database, carry no password (a prompt asks for it) and refer to a local copy of any certificate:

```bash
age -d -i cma-backup.agekey cma_server-<old-version>.dump.age \
  | PGSSLMODE=require pg_restore -d '<connection-string-for-restored-database>' --no-owner --exit-on-error
```